Grace, chief of staff at an online tutoring company, has reserved time in a leadership meeting for a report on product health. She wants to know what the finished document will contain.

A review generated by the metrics-review skill, part of Anthropic's Product Management plugin in the anthropics/knowledge-work-plugins repository, has seven parts in this order:

1. Summary
2. Metric Scorecard
3. Trend Analysis
4. Bright Spots
5. Areas of Concern
6. Recommended Actions
7. Context and Caveats

The Summary is 2-3 sentences long and covers overall product health, the most notable changes and the key callout. The Metric Scorecard that follows is a table for quick scanning. An executive short on time can read those two parts first, while the later parts explain the trends, list what is going well and what needs attention, propose next steps, and note data limits.